Thirty days is the age past which dated folders of outside-counsel status drafts can be deleted in the litigation-legal plugin, part of Anthropic's claude-for-legal repository. The folders pile up over time, and the plugin's documentation says they are no longer needed once two things have happened: outside counsel has responded, and the matter history has been updated. This guidance appears under "Housekeeping" in the `_README.md` of the `oc-status/` folder.